**One oversized call slipped into our Claude Haiku 5.5 traffic this afternoon. Should I warn finance that the morning's calls will be repriced?**

There is nothing to warn them about for the morning's calls. Claude Haiku 5.5 charges higher prices on a request whose prompt is over 100,000 tokens, and each request is priced on its own. Earlier requests keep the prices they were billed at. If three calls had prompts of 30,000, 70,000 and 120,000 tokens, only the third pays the higher prices. To see which side of the threshold a request falls on, count all of its input tokens, including cache reads and cache writes. A request over 100,000 tokens pays the higher prices even when part of its prompt is a cache hit.